**We issue workload identities through Vault. Can the MCP tunnel Helm chart use that token and skip the Kubernetes ServiceAccount one?**

Yes. In the Anthropic Helm chart for Claude Platform MCP tunnels (research preview), the setup component authenticates through Workload Identity Federation, and by default the chart projects a Kubernetes ServiceAccount token for it. An OIDC token from another identity provider, such as Vault, SPIFFE or a cloud-SDK sidecar, can replace that.

Mount the token using `setup.extraVolumes` and `setup.extraVolumeMounts`, then set `api.wif.tokenFile` to the mount path. You don't have to define the environment variable yourself: the chart gives `ANTHROPIC_IDENTITY_TOKEN_FILE` that path as its value, and the setup component loads the token from that location.